# Before you force a new service account: three decisions

Replacing an `anthropic_service_account` through the Anthropic Terraform provider can fail for two separate reasons. A forced replacement is one triggered by `-replace`, `replace_triggered_by` or a tainted resource. Settle these points first.

**Is deletion protection on?** Assume so unless the configuration says otherwise. Service accounts have the `deletion_protection` argument, as do types such as `anthropic_workspace`, `anthropic_federation_rule` and `anthropic_skill`, and the default is `true`. Accounts that were imported, or created under an earlier provider build, get that default too.

- If it is on, turn it off in an earlier apply.
- If it is already off in state, continue.

**Can a passing plan be trusted?** Not while protection is on. The provider isn't told about forced replacements, so the plan may report no errors and the apply still fails. Resources that depend on the account can be destroyed before the apply halts.

**Does the account use `create_before_destroy`?** If it does, the order of operations creates a conflict. Terraform makes the new account while the old one is still unarchived, and two unarchived service accounts may not have the same name, so the creation fails. Choose a new `name` and include it in the same apply that performs the replacement:

```hcl
resource "anthropic_service_account" "ci" {
  name                = "ci-runner-2" # previously "ci-runner"
  deletion_protection = false         # applied beforehand
  # other arguments omitted

  lifecycle {
    create_before_destroy = true
  }
}
```

The resulting sequence has two applies. The first records `deletion_protection = false`, and the second forces the replacement under the name `ci-runner-2`.